**Briefing: how Claude Cowork caught on at HubSpot**

*Background.* HubSpot is an agentic customer platform for marketing, sales and customer service teams. Its product and marketing teams are scaling Claude Cowork, which lets Claude work with local files and complete tasks autonomously. The points below come from HubSpot leaders interviewed by Anthropic.

*Adoption among product managers.* Kolin Koehl, Sr. Director of Product Management and GM of Service Hub, was most surprised by how quickly Cowork clicked for PMs. According to Koehl, "It started as a pilot and immediately turned into us onboarding our entire PM org."

*Peer learning.* HubSpot has a Slack channel where PMs share their AI experiments. After the rollout, Koehl said, PMs filled it with demos of how they set up their "Cowork brain" and which workflows they were executing. Koehl described the learning as "contagious" and called Cowork "a new way to get product work done," not just a tool for PMs.

*Groundwork.* Jon Blackwell, Manager of Business Systems, tells new teams not to skip the setup. That means establishing connections, identifying relevant pre-built skills, configuring settings to fit the workflow, and writing a thorough personal context file, because more context makes Claude's outputs more useful. Blackwell compared the process to onboarding a new teammate more than to configuring software.

*The moment teams are won over.* Blackwell's suggested early win is a Mission Control Dashboard. With connections such as Google Drive, Asana, Slack and calendar configured, Claude can gather context from all of them in one place. In Blackwell's experience this low-effort, high-visibility project tends to be when teams go "from curious to convinced."